**The `differs from the 'high' in effect before it` error**

This wording belongs to a Claude API 400 raised when effort changes mid-conversation with thinking off (`"disabled"` or `"between_tools"`), on a model that limits effort in that state:

```text
messages.N: output_config.effort 'low' differs from the 'high' in effect before it; effort cannot change when thinking is disabled on this model. Use effort 'high', or enable thinking.
```

The `messages.N` prefix points to the message that set the new level. Either hold one level, `high` or below, or move to adaptive thinking so effort can vary.